Two approvals sit in a sports league's admin queue: first "archive last season", then `python import_fixtures.py fixtures.csv`. The secretary opens the file, checks it, goes to lunch and then allows the second request. The import starts before the archive step, and the fixtures loaded differ from the ones she read.

Both surprises follow from how approvals work in Claude Managed Agents sessions with async tools (`async_tools={"type": "enabled"}` at creation), where the agent keeps working while calls wait. A call that you allow can start while an earlier call still waits, so the queue's order isn't enforced for you. To have the archive step decided first, answer it first.

A `user.tool_confirmation` also covers only the call's input, here the command text. It doesn't cover `fixtures.csv`, other files, or the shell's working directory and variables, which other calls can change while the approval waits.